**Questions and answers: Anthropic's Non-User Privacy Policy and its origin**

*Where did the Non-User Privacy Policy come from?*
It began as the Notice on Model Training, which Anthropic published with its Privacy Policy update effective December 17, 2024. That update also placed a link to the notice in the Privacy Policy.

*What did the original notice explain?*
It described how Anthropic's large language models are trained and how personal data obtained from third-party sources may be used as part of the training process.

*Did it address people who have no Claude account?*
Yes. The notice included information about the ways in which personal data of individuals who are not registered users of Anthropic's services may incidentally be processed as part of those services. It also covered the privacy rights that such individuals may have over their personal data.

*When did the name change?*
The change came with the Privacy Policy updates announced for September 28, 2025, whose effective date was later moved to October 8, 2025. Anthropic both updated the "Notice on Model Training" and renamed it the "Non-User Privacy Policy".

*Did the December 2024 update say anything about commercial users?*
It did, in the Privacy Policy itself. Anthropic revised the wording to give more relevant examples of the instances in which it acts as a data processor, the role it holds when processing personal data on behalf of its commercial users.

*Was anything revised about how people talk to Claude?*
The same December 17, 2024 update adjusted the policy's wording to better reflect the variety of interaction methods available with Claude, and it gave dictation as an example.